The 510(k), De Novo and PMA pathways each get one database and one regulation in the device resource table of Anthropic's Clinical Trial Protocol skill (repository anthropics/healthcare). The 510(k) Database is for searching for predicate devices, and 21 CFR 807 Subpart E explains 510(k) requirements. The De Novo Database is for finding novel device precedents, with 21 CFR 860.260 covering the De Novo process. The PMA Database is for researching Class III approvals, and 21 CFR 814 covers PMA requirements.